**New items under srt's Windows profile read grant**

The profile read grant in the Anthropic Sandbox Runtime (srt) Windows alpha opens a list of named profile directories to sandboxed commands for reading. When a directory was granted whole, with one inheriting entry, whatever is created inside it later can be read immediately, with no refresh. A new directory that the list does not name is treated the opposite way: the grant never makes it readable.